Before rolling out a new sales data add-on for Claude, an enablement trainer wants a one-slide inventory of everything it contains, so that new hires know what they can ask for.

For the Lusha plugin, the Claude marketplace listing shows six components under "What's included":

- `enrich-contact` looks up a person's verified phone numbers, email and company context.
- `lookalike-prospect` finds companies or contacts similar to a set of references.
- `outreach-research` builds a reusable outreach positioning brief.
- `outreach-sequence` drafts personalized B2B outreach for contacts the user already has.
- `prospect` builds a targeted list of contacts or companies.
- `save-or-export` saves results to a Lusha Workspace table or exports them to the user's CRM.

Those six names, each with its one-line purpose, give the trainer the full listed contents of the Lusha plugin for Claude.